**Q: Experienced backend dev here, confused by the word "server" appearing twice. In the Claude Academy "Claude with Amazon Bedrock" chatbot, is "our server" the same thing as the MCP server?**

They are two different things. The application's own server contains the Model Context Protocol (MCP) client. That client communicates in both directions with a separate MCP server, and the MCP server's tools read and update the documents. The client looks after user interaction and the chat interface, while the MCP server supplies the document operations. Both components sit in a single codebase in this CLI chatbot project for educational reasons only; a real-world project typically implements either the client or the server.